**If I connect Sent to Claude, I believe it only sees the organization I authorize and not everything else in Sent. Have I got that right?**

Yes. The Sent connector's listing in the Claude marketplace says that Claude can access only the Sent organization and Sender Profile you authorize. Within that scope, the actions still have real effects. Messages that Claude sends through Sent reach real recipients. Creating a Sender Profile can claim a phone number and bring registration fees, while deleting one can disconnect WhatsApp and release its numbers.